**Editing a file with a copyright notice in Claude quickstarts**

A contributor who modifies a file bearing a copyright notice in the anthropics/claude-quickstarts repository has an extra step to complete. The legal rule in the CLAUDE.md development guide asks for the modification to be recorded, and the record belongs in the same subdirectory as the edited file. The place to write it is that subdirectory's CHANGELOG.md.